A help desk administrator at a Claude Enterprise organization gets a ticket: a sales manager cannot recall which workbook he was in when he asked Claude for Excel to rework the regional totals. She has been asking him to search his recent files by hand.

Her organization routes Claude for M365 telemetry to a custom OpenTelemetry collector, so the spans can answer this. Each user turn has a root span named `agent.query`. In a Claude Enterprise deployment she does the following:

1. Filter `agent.query` spans by `user.email` or `user.account_uuid`, together with `session.id`.
2. Order the matching spans by timestamp.
3. For each turn, read `user.message` for the prompt and `document.url` for the file.

A turn cut off by closing or reloading the task pane may lack its `agent.query` span, which leaves that prompt missing.